**Q: I'm new to trial safety. My understanding is that "serious" just means a high grade, so a Grade 1 event could never be an SAE. Is that how the clinical-trial-protocol skill treats it?**

That understanding is mistaken, and the skill in Anthropic's healthcare plugin (anthropics/healthcare) flags the point as important. Severity is the grade from CTCAE v5.0 (Common Terminology Criteria for Adverse Events), running from Grade 1, mild, to Grade 5, death. Seriousness is a separate question: whether the event meets one of the criteria for a serious adverse event (SAE), such as new or prolonged hospitalization. The skill's own example is a Grade 1 reaction requiring hospitalization, which is an SAE despite its mild grade.